A registry abstractor is drafting a list of fields to pull from lung clinic notes and wants an example whose layout he can read from top to bottom. The clinical-note-extract skill in Anthropic's anthropics/healthcare repository bundles one: a synthetic pulmonary consult for COPD, with an invented patient.

Its sections run in this order: reason for consult, HPI (history of present illness), PMH (past medical history), medications, a pulmonary function test (PFT) table, interpretation, and assessment/plan. The PFT table gives values before and after a bronchodilator (BD), plus percent predicted:

```
                  Pre-BD     Post-BD    %Pred (post)
FEV1 (L)          1.08       1.21       47
FVC (L)           2.55       2.64       72
FEV1/FVC                     0.46
```

FEV1 and FVC therefore each have three numbers, while the FEV1/FVC ratio appears only in the post-bronchodilator column. A field in his list has to say which column it means.